**List Memory Versions URL on Claude Platform on AWS**

List Memory Versions on Claude Platform on AWS returns a memory store's version history from a regional host. The host name is `aws-external-anthropic.$AWS_REGION.api.aws`, where `$AWS_REGION` stands for the AWS region. After the host comes the same path that this beta endpoint uses on the Claude API, with `$MEMORY_STORE_ID` holding the store's `memstore_...` ID.

```
https://aws-external-anthropic.$AWS_REGION.api.aws/v1/memory_stores/$MEMORY_STORE_ID/memory_versions
```